A sales analyst had Claude write an HTML dashboard, saved in a folder on his computer. In the preview, the link to the company homepage works, but clicking a customer's "view on map" link produces no response.

Claude Desktop's preview has a rule for HTML files in a folder on your computer: a link does nothing if the text of the file doesn't contain its address. One way this happens is that a script in the file makes the address at the moment you click. A map link assembled from customer data on click fits that description.

He can ask Claude to write each full address into the text of the file. Claude Desktop opens website links in the browser, asking first for some. This describes the latest version and also applies to deployments with an organization's own model provider.